Passing a design to developers calls for a spec, and Claude can write one that covers five things: measurements, design tokens, component states, interaction notes and edge cases. The designer shares a Figma link, or else supplies a description or screenshot when working without integrations. For exact measurements and tokens, the Figma MCP connector is the integration to attach. In the Design plugin from `anthropics/knowledge-work-plugins`, this workflow starts with:

```
/handoff
```